**Before I cite the Claude Opus 5.5 SWE-bench Pro results in a design review: how many runs sit behind each effort level? I assume they're all replicated equally.**

They aren't. Anthropic averaged two runs each for `low`, `medium` (the Claude Opus 5.5 default) and `high` effort, but the `xhigh` figure comes from a single run. All of them ran on September 19 to 20, 2026, on Anthropic's subset of the SWE-bench Pro coding benchmark.

Every run had a cap of 16,384 tokens per turn, the same cap that the August 2026 Claude Opus 5 runs used. It cut off just 2 attempts, both at `xhigh`, and none at `low`, `medium` or `high`. In the review, note that `xhigh` is both the unreplicated setting and the only one that the cap touched.